`ant apply`, a command of the `ant` CLI, turns each new file in the Slack × Claude Managed Agents quickstart (anthropics/claude-quickstarts) into a new resource. The file can be `memory_stores/<name>.yaml`, `vaults/<name>.yaml` or another `agents/<name>.md`. Run the command naming whichever directories exist:

```bash
ant apply --yes agents environments memory_stores vaults
```

It creates the resource and records it in `claude-lock.json`. The ID is then read in `src/resources.ts`, the same way the agent's ID is read.